A defense lawyer for a trucking company plans to rely on an affirmative defense in a negligence suit. She wants a checklist of what that defense requires, but she worries that a generic list will not match the law in her court.

The `--civil` mode of the `/claim-chart` skill, in Anthropic's litigation-legal plugin (repository anthropics/claude-for-legal), starts by requiring two inputs: the cause of action or defense, and the side. She runs:

```
/claim-chart --civil
```

The skill tells Claude to take the baseline element list from `references/element-templates.md` in the skill directory. That list is only a starting point. Before mapping any evidence, Claude is told to confirm with her the controlling pattern instruction or statute. The step addresses her worry directly, since the skill holds that the controlling authority in the user's jurisdiction may differ from the listed elements and always controls.